A junior associate at a venture fund wants a roundup of recent fundraising in climate technology, but she knows only the industry and has no company names to offer. The funding-digest skill of the partner-built S&P Global plugin, in the GitHub repository anthropics/financial-services, has a file for this case. It is `sector-seeds.md`, titled "Sector Seed Companies Reference", and it sits at `plugins/partner-built/spglobal/skills/funding-digest/references/sector-seeds.md`.

The file lists seed companies by sector. A seed is a starting company, and the skill uses seeds to bootstrap a company universe, meaning the set of companies it will look at, when the user names a sector but no specific companies. For the associate's request, the Climate Tech list supplies Redwood Materials, Form Energy, Commonwealth Fusion, Sila Nanotechnologies and Climeworks as the starting points.